By default, an identity provider in a Claude parent organization is open to "Everyone at its domains". An admin can narrow that to "Only people in its SCIM directory" with the setting "Who can sign in with this identity provider?". A second setting, "Show this identity provider on the sign-in page?", governs its visibility at sign-in. These controls serve split domains (one domain, several providers), a beta on Enterprise plans and Claude Platform for parent organizations enrolled in centralized management. Both are found on the provider's page under **Single sign-on**.